**Q: Does the Claude Models API report context management support as one yes/no value, or is it broken down further?**

It gives both. In the example response of the Get a Model endpoint (`GET /v1/models/{model_id}`), which describes `claude-opus-5-5`, `capabilities.context_management` has an overall `supported` flag and three named entries beside it. They are `clear_thinking_20251015`, `clear_tool_uses_20250919` and `compact_20260112`, and each has its own `supported` flag:

```json
"context_management": {
  "clear_thinking_20251015": { "supported": true },
  "clear_tool_uses_20250919": { "supported": true },
  "compact_20260112": { "supported": true },
  "supported": true
}
```

To check one entry, use its full path, such as `capabilities.context_management.compact_20260112.supported`.